# Questions and Answers on the Initiating-Coverage Valuation Reference

These answers concern `valuation-methodologies.md`, a reference of the initiating-coverage skill in the equity-research plugin of Anthropic's anthropics/financial-services repository.

**How are past acquisitions laid out for analysis?**
They go in a precedent transactions table with eight columns: Date, Target, Acquirer, Deal Value, EV/Revenue, EV/EBITDA, Premium and Rationale. EV stands for enterprise value, and EBITDA for earnings before interest, taxes, depreciation and amortization. A median row summarizes the two multiples and the premium.

**What is a valuation bridge?**
It is a single framework presenting discounted cash flow (DCF) analysis, trading comps (multiples of similar public companies) and precedent transactions together. Every method shows an enterprise value, an equity value, a price per share and a weight. Price times weight, summed across the methods, gives the weighted-average price. The illustrative bridge puts 50% on a DCF price of $42.00, 30% on a comps price of $45.00 and 20% on a precedent price of $48.50, for $44.20 per share.

**Are those weights fixed?**
No, four considerations move them. Greater confidence in the forecasts lifts DCF. A bull or bear market affects the reliability of comps. Precedent transactions count for more when the company is in play or its industry is consolidating. Maturity shifts weight toward comps, and growth shifts it toward DCF.

**How is the valuation cross-checked?**
Five sanity checks apply. The analyst asks whether the current valuation is in line with historical multiples, whether the premium or discount to peers is justified, what growth the market is pricing in, what internal rate of return (IRR) is implied from current price to target price, and whether the total market cap makes sense.